**Q: Security review question. In a Claude Managed Agents session with async tools, suppose an "allow" confirmation shows up that my Python process never sent. What should happen to that custom tool call?**

It shouldn't execute. A script written by the agent can confirm its own call if it has a Developer API key or a Claude API access token, so keep those from the agent. Anthropic's example client also keeps `approved`, a set that only its own approval function fills:

```python
if call.evaluated_permission == "ask" and call.id not in approved:
    raise PermissionError("this client didn't approve the call")
```

The exception is caught and returned as a `user.custom_tool_result` with `is_error` True. Calls waiting for the echoed confirmation live in a dict, `asked`. On the echo, `asked.pop(event.tool_use_id, None)` removes the call whether the result is allow or deny.